**Aren't all the specific error codes 400s?**

My handler for the beta Claude Messages API reads `error.details.error_code` only when the status is 400. A colleague says I'm missing cases. Is she right?

**Answer:** She is. Codes with other HTTP statuses include these:

- **402:** `linked_organization_billing_unavailable`, `linked_organization_spend_limit_reached`
- **403:** `linked_billing_required`, `organization_mcp_servers_disabled`, `organization_media_urls_disabled`, `permission_not_held`, `user_profile_billing_not_authorized`, `user_profile_not_billable`
- **404:** `thread_not_found`
- **409:** `skill_read_blocked_undecryptable`
- **413:** `request_body_too_large_after_decoding`
- **429:** `contract_spend_limit_reached`

That list isn't exhaustive, so have your handler check the field at any error status. Streaming adds one more case: after the stream has started, the status is already 200, and a later error arrives through the stream with no status of its own.